An office manager upgraded from Claude Max to a Team plan this morning, and by afternoon the bank statement shows the new charge but nothing returned for the old plan. Nothing has gone wrong yet.

After an upgrade from Claude Pro, Max, or Ultra to Team, the prorated refund for the unused portion of the individual plan is issued about 24 hours after the Team payment goes through. Depending on the bank, several more business days can pass before it shows on the statement. The refund is automatic, so there's no request to file.

Timing differs for Google Play purchases. They skip that wait, although the refund can still take a few days to appear. App Store subscriptions are handled separately, with refunds requested through Apple.